**What List Plugin Installation Settings contains**

List Plugin Installation Settings (`GET /v1/organizations/plugins/{plugin_id}/installation_settings`, part of the Claude API's Plugins API for Claude Enterprise organizations) returns two kinds of entry for an organization-owned Plugin. One is the Plugin's own organization-wide setting. The other is the setting that each RBAC Group holds for itself. The organization-wide entry is not always present: it is absent for as long as the Plugin inherits the default of its marketplace.